A platform engineer named Mei notices something uneven after a policy update: the team's HTTP hook has stopped running for most developers but still fires for one colleague.

Two Claude Code managed settings (organization-deployed policy) govern this. `allowedHttpHookUrls` lists URLs that HTTP hooks may use, and `httpHookAllowedEnvVars` names variables that may be interpolated into hook headers. In Claude Code v2.1.267 or later, an invalid value makes Claude Code enforce an empty managed allowlist until it is fixed; if only one entry is invalid, just that entry is stripped. Earlier versions drop the whole key when its value or any entry is invalid.

Both keys merge across settings files, which explains the colleague: a hook still runs if a user, project, or local settings file lists its URL, and a header variable is still interpolated if one of those files names it. Mei finds the bad value with `claude doctor`.